Marta runs IT for a logistics firm with 400 office staff, most of whom would use an AI assistant only a few times a month. Her finance director dislikes buying a licence for every person and wants the cost to appear on the cloud bill the company already pays.

Claude Desktop on third-party (3P) matches that request. It is a deployment mode of Claude Desktop in which all model inference, the step where the model processes a prompt and produces its answer, is routed through a provider that the organization configures. There is no seat licensing. Pricing follows token consumption, and the invoice comes from the company's cloud provider. For Marta's budget, that means the cost tracks how many tokens staff consume, not how many staff have the app.